Acceptance of a request says nothing about whether its schema works on the backup model. A Claude API call using structured outputs or strict tool use can pass without error, be refused, and return that refusal untried elsewhere. This happens when a model later than Claude 5.5 is requested or used as fallback, and the schema can't be enforced on the fallback model, perhaps because of a non-JSON-Schema keyword or that model's limits (tighter on Claude 5.5 and earlier). The gap belongs to server-side fallback, which is in beta.